The memo template in the internal-investigation skill, part of the employment-legal plugin in Anthropic's claude-for-legal repository, follows what the skill calls standard internal investigation memorandum practice. It opens with the work-product header, which differs by user role, and then a heading block with status PRELIMINARY DRAFT and To and From left for the attorney to fill in. Its sections, in order, are Executive Summary, Background and Scope, Methodology, Factual Findings, Credibility Assessment, Relevant Policies, Conclusions, Recommendations, Appendix A (Chronology of Events) and Appendix B (Documents Reviewed).